The example evaluation that Anthropic provides for Claude ticket routing scores a classifier on two key metrics. One is accuracy and the other is cost per classification. Test cases are a prerequisite, since the evaluation needs something to run on. Those two metrics are not necessarily the full list: an application might call for assessing Claude on other axes, depending on which factors are important to it.